Linking Claude and Claude Console organizations so that they share single sign-on (SSO) leaves their billing, invoicing and usage tracking as they were, since each individual organization continues to handle these at its own level. The link concerns only identity and access, meaning domain verification, SSO configuration and the provisioning of users. Those three functions are the whole job of the shared entity known as the parent organization.